A developer at a recruiting agency glues her instructions and a call transcript into one long string before sending it to Claude, so every change to the instructions means editing the code that builds that string. The Claude Cookbook Deepgram notebook (published April 10, 2024) keeps the two apart using the Anthropic Python SDK. The whole transcript becomes a single message with the role `user`, and the task instructions go in the separate `system` parameter of `client.messages.create`:

```python
formatted_messages = [{"role": "user", "content": message_text}]

response = client.messages.create(
    model="claude-opus-5-5",
    max_tokens=1000,
    system="Your task is to generate a series of thoughtful, open-ended questions for an interview based on the given context.",
    messages=formatted_messages,
)
```

Here `message_text` is the plain transcript string, `client` is an `anthropic.Anthropic` client, and the `system` text is the opening sentence of the notebook's longer prompt. She can now swap transcripts without touching the instructions.